Late on a Friday, an IT administrator named Gareth is fixing a background script that calls Zoom for his company. It stops working after an hour, and he has been searching Zoom's token response for something to renew the credential with. Nothing of the kind is there.

His script uses S2S (server-to-server) OAuth. According to the oauth skill of the partner-built Zoom plugin in Anthropic's knowledge-work-plugins repository, Zoom's S2S OAuth and Chatbot flows issue an access token that lasts 1 hour and no refresh token. A refresh token is the credential that other flows use to obtain new access tokens without user re-authorization. Since none exists here, the skill warns against trying to "refresh". The strategy that it gives for both flows is to request a new token before expiration, so Gareth changes the script to ask for a fresh access token before the hour ends.